**A study aid that repeats the same textbook chapter**

Kwame teaches chemistry and maintains a small study aid, built on version 0.25.0 of the Anthropic TypeScript SDK. Each student question resends the same long chapter, he assembles streamed replies with his own code, and he would like the client to run in a web page.

Two August 2024 releases cover those needs. Version 0.26.0 (2024-08-14) added the prompt caching beta, which concerns caching prompt content like his chapter, and it added streaming helpers to the client. One week later, version 0.27.0 (2024-08-21) added support for browser usage.

Stopping at 0.26.0 would give Kwame prompt caching and the streaming helpers but leave out browser support, so 0.27.0 is the earliest version with all three. Prompt caching was labeled a beta when it arrived in 0.26.0.